"Anthropic measured about a third cheaper, so we'll save a third." The founder of a patent-search tool put that line in a planning memo after reading that Claude Opus 5.5 with Claude Sonnet 5.5 subagents undercut one default-effort Opus 5.5 session per part on an internal defect-search benchmark.

Such figures may not transfer. They reflect list prices at the time of measurement, and they drift as models and prices change. The workload moves them too, through its escalation rate (how often a smaller model hands a decision up), how cleanly its tasks split into parts, and how long its transcripts run.

The method stays the same even as the numbers shift. Pull real tasks from production logs, write an outcome check for each, record cost per task beside the score, and compare configurations on the tool's own results.